Watching particular resources for updates no longer uses the `resources/subscribe` RPC in Model Context Protocol (MCP) version 2026-07-28. A client that wants `notifications/resources/updated` for certain resources names their URIs when it opens a stream with `subscriptions/listen`. The URIs go into a string array inside the request's `notifications` filter, whose type is `SubscriptionFilter`. That array, the replacement for the former RPC, is called `resourceSubscriptions`.